**Q: Claude Enterprise audit logs: where's the export, who can run it, and how far back does it go?**

Open Organization settings > Data and Privacy and click "Export logs". Organization Owners and Primary Owners can do this. Triggering the export gathers all of the organization's audit logs from the past 180 days.

Two exceptions apply. The button can't be used when the organization has customer-managed encryption keys; audit log events are then available in the Compliance API. And an organization that runs Claude Desktop on a third-party provider (3P) and manages it from the Enterprise Admin Console has no Data and Privacy page, so its button is on the Telemetry & updates page under Desktop 3P.